**What is Versine on the Claude marketplace, and does it let Claude move my money?**

Versine is a plugin listed on the Claude marketplace that lets you send, request and split money with friends from within Claude. A plugin here is an add-on that gives Claude a set of tools for working with an outside service, in this case your Versine account.

Claude can take part in moving money, but it does not have the final say. According to Versine's listing, every payment is approved by you in the Versine app. The conversation with Claude is where you set up the send, request or split, and the Versine app is where you approve the payment.